The reference Docker Compose deployment of MCP Tunnels, Anthropic's private-beta feature for connecting Claude to MCP servers in a private network, hardens its containers in five ways. They run as non-root UID 65532, use a read-only filesystem, forbid privilege escalation, drop all Linux capabilities and pin images by SHA256 digest. On the `mcp-gateway` service, `stop_grace_period: 30s` should match `shutdown_timeout` in the gateway config. Adapting the reference deployment to an organization's security requirements is that organization's job.

```yaml
mcp-gateway:
  image: us-docker.pkg.dev/anthropic-public-registry/images/mcp-gateway@sha256:62ddf0897778c80997ca789189a8a0bd63df241659d661ff9d5b0e06b5ee1dcd
  user: "65532:65532"
  read_only: true
  security_opt:
    - no-new-privileges:true
  cap_drop:
    - ALL
  stop_grace_period: 30s
```